Omar Bed-Mohamed, Director, Enterprise Technology Partnerships at Snowflake, commented on Claude Marketplace in an Anthropic article dated September 23, 2026. Bed-Mohamed said Claude runs directly in Snowflake, so customers' governance, context and permissions are already in place. Bed-Mohamed also said Claude Marketplace lets customers "direct part of their Anthropic commitment straight to Snowflake for AI workloads."